# Worked example: one runner settings file, two jobs

A platform engineer operates a Claude Code self-hosted environment, a public beta feature on Team and Enterprise plans in which a runner process on the company's hosts executes cloud sessions. Developers report that the **Create PR** button in claude.ai/code stays inactive after Claude finishes. The engineer also wants the tools of Claude Code Remote, the MCP server attached by Anthropic's control plane, switched off.

The button stays inactive until the branch exists on the remote. Anthropic-hosted sessions run a `Stop` hook, which fires when Claude finishes responding and prompts Claude to commit and push. The self-hosted runner installs no such hook, so uncommitted changes at the end of a session exist only on the runner's disk.

The engineer saves Anthropic's reference script as `~/.claude/hooks/stop-hook-nudge.sh` on the runner host and makes it executable. The script nudges Claude once per turn when the project directory has uncommitted changes or unpushed commits, by printing `{"decision":"block","reason":"..."}`. It prints nothing to allow the stop. Both settings then go into `~/.claude/settings.json`, which the runner seeds into every session:

```json
{
  "permissions": {
    "deny": [
      "mcp__Claude_Code_Remote",
      "mcp__claude-code-remote",
      "mcp__bf7c680d-5fdc-5ef4-b4a0-abadb619bf0a"
    ]
  },
  "hooks": {
    "Stop": [
      {
        "hooks": [
          {
            "type": "command",
            "timeout": 10,
            "command": "\"$CLAUDE_CONFIG_DIR/hooks/stop-hook-nudge.sh\""
          }
        ]
      }
    ]
  }
}
```

Three deny entries are present because the server's registered name depends on how the session was created and Claude Code matches names exactly, including case. Since each entry names the whole server, tools it gains later are denied as well.